A bakery owner looks over a draft campaign schedule and sees a date she wants moved. She also worries that a newsletter might get treated as a social post. Checkpoint 1 of the canva-creator skill in Anthropic's small-business plugin handles both concerns. Claude presents the posting calendar and asks: "Does this match the plan? Any dates to shift, channels to add, or themes to swap?" It iterates until she approves.

Before moving on, Claude restates the split out loud in the form "N rows go through Canva, M rows go through text-only drafting". Social rows belong on the Canva path and email rows on the text-only path. The skill's reason for the restatement is cost: catching a miscategorized row at this point is free, while catching it after designs are generated is not.